A wholesale baker switched his report delivery to Canva. His list of unpaid invoices used to appear as a table, and now it arrives as a plain list with no chart. He asks what happened to the layout.

The change follows from what the format can hold. According to the artifact style guide of Anthropic's small-business plugin, a Canva Doc takes only headings, paragraphs, bold, italics and lists. Skills working under the plugin's `canva` output preference adapt their content to those five elements. They turn each table into a list with one line per row, so every invoice that was a row becomes one line. They leave charts, images and links out of the doc entirely. The baker's document matches what the guide tells skills to produce for Canva.